**Passing locally is a narrower test**

Lena, who builds tools for real estate agents, ran this Claude Code command on her plugin and saw `✔ Validation passed`:

```bash
claude plugin validate ./your-plugin
```

She takes that as proof that the plugin is ready to list, although she hasn't written a README yet and doesn't know whether someone else already uses the name.

The message promises less than that. The `claude plugin validate` command in Claude Code, Anthropic's command-line coding tool, only checks that a plugin's files are well-formed. It does not check the Claude plugin directory's requirements, such as whether the plugin has a README and license or whether its name is taken.

Those are checked by the **Validate** button in the developer portal at claude.ai/directory/manage. Lena should run it against her repository before she submits.